At a farm equipment supplier, the platform team has already written JSON descriptions of each function's arguments. Mei, who is adding Claude to their Go backend, wants to reuse that JSON as written instead of translating it into struct tags.

The fitting constructor in the Anthropic Go SDK is `toolrunner.NewBetaToolFromBytes`, which creates a tool from a JSON schema supplied as bytes. Its arguments are the tool name, a description, the schema bytes and the handler, the function that runs when the tool is called. It returns the tool and an error.

```go
type GetWeatherInput struct {
	City string `json:"city"`
}

weatherTool, err := toolrunner.NewBetaToolFromBytes(
	"get_weather",
	"Get current weather for a city",
	[]byte(`{
		"type": "object",
		"properties": {
			"city": {"type": "string", "description": "The city name"}
		},
		"required": ["city"]
	}`),
	func(ctx context.Context, input GetWeatherInput) (anthropic.BetaToolResultBlockParamContentUnion, error) {
		// Your handler here
	},
)
```

The struct carries only a `json` tag, because the schema comes from the bytes.